**Can disabling our key double as an instant off switch for a workspace?**

I was going to script it so one command halts all Claude calls.

**Answer:** It won't be instant. On Claude Platform, after you revoke or disable a customer-managed key (CMEK), the encryption key you hold in your own key management service, requests can keep succeeding for up to an hour. After that, requests to the workspace fail.

This timing assumes the key has taken effect, which can take up to a day on a workspace that was already serving traffic when the key was attached. Note too that requests that fail while the key is off aren't retried once you re-enable it. Customer-managed keys are offered through Enterprise Frontier Safeguards, currently in beta, or Enterprise Data Controls.